An attorney whose purchase agreement is held by outside counsel can still get a starter integration tracker and complete it as more information arrives. Acceptable substitutes include a Required Consents list alone, a term sheet or deal summary, outside counsel's to-do list or post-close checklist, a closing checklist, or an existing workplan to import and continue. Even a plain account of who was acquired, when it closed and what remains open will work. This progressive build-out is part of the design of integration-management, a skill in the corporate-legal plugin of Anthropic's claude-for-legal repository.